**Q: Does the keypress action differ between `computer_20251124` and Claude's `computer_toolset_20260801`, or can I reuse my function untouched?**

Update it. On the toolset, the `key` member accepts an optional `repeat` field, a count from 1 to 100 that says how many times to press the key.

The risk is easy to miss with lenient code. A handler written for an earlier computer use tool version may skip input fields it doesn't recognize. Given a call where `repeat` is 10, such a handler would press the key one time, so the screen ends up in a different state than the one requested. Read `repeat` from the input when it is present and press the key that many times.